**Q: Claude Code says `401 Invalid authentication credentials` and `/status` lists only my login, with no API key. Should I keep logging in until it works?**

Run `/login` once. If the credential was revoked, a fresh login replaces it. If the same message comes back for the same login account, the account or organization is no longer active. That covers a deactivated account, a disabled organization, or an organization that removed your access. At that point, check the account and organization that `/status` reports, and ask your organization admin to restore access. An exception applies when `ANTHROPIC_BASE_URL` points at an LLM gateway: the text after `401` is then the gateway's own message.